**`io.modelcontextprotocol/events`**

`io.modelcontextprotocol/events` is the identifier of the Events extension for the Model Context Protocol (MCP), as set by SEP-3415 (created 2026-10-05). The extension is defined for protocol revision `2026-07-28` and later. It depends on three things that earlier revisions lack: per-request client capabilities, `server/discover` and `subscriptions/listen`. A server advertises the identifier in the capabilities it returns from `server/discover`:

```jsonc
{
  "result": {
    // Other response fields...
    "capabilities": {
      "extensions": {
        "io.modelcontextprotocol/events": {
          "listChanged": true,
        },
      },
    },
  },
}
```